The Video SDK Windows 5-Minute Preflight Runbook is a checklist in the partner-built Zoom plugin, a Claude plugin for planning, building and debugging Zoom integrations. It lives in Anthropic's GitHub repository anthropics/knowledge-work-plugins at this path:

```
partner-built/zoom-plugin/skills/video-sdk/windows/RUNBOOK.md
```

Its opening instruction is "Use this before deep debugging." The checks apply to integrations built with the Zoom Video SDK on Windows, and they are meant to be run first, ahead of any detailed investigation of a failure.